The token exchange request of Workload Identity Federation on Claude Platform, sent to `POST /v1/oauth/token`, has four required JSON fields. `grant_type` is a fixed string, `urn:ietf:params:oauth:grant-type:jwt-bearer`. `assertion` carries the OIDC JWT from the identity provider. `federation_rule_id` is the tagged `fdrl_...` ID of the federation rule to evaluate. `organization_id` is the UUID of the Anthropic organization. With placeholder values, the required fields look like this:

```json
{
  "grant_type": "urn:ietf:params:oauth:grant-type:jwt-bearer",
  "assertion": "eyJhbGciOiJSUzI1NiIs...",
  "federation_rule_id": "fdrl_...",
  "organization_id": "<organization UUID>"
}
```